To track progress through courses or earn completion badges for learning Claude and AI, a person has to select Sign in and use a Claude account. Simply browsing the courses and tutorials on the web carries no such requirement and is open to anyone. These are the access rules of Claude Academy, which is generally available at academy.claude.com.